**Writing handlers for Claude's browser use tool. Does every action have to return a screenshot, or what should each one send back?**

Only two members of the `browser_toolset_20260801` toolset require an `image` block in their result: `screenshot` and `zoom`. The four tab-management members, `new_tab`, `list_tabs`, `switch_tab`, and `close_tab`, each return exactly one `browser_state` block, the content block that reports browser details such as tabs, with no text or image.

Every other member returns a `text` block. For an action such as a click, that can be a short acknowledgment like `Clicked element ref_2.`, where `ref_2` is an element reference. For a member that produces output, such as `read_page`, the text block holds that output.